Picture a note-taking app for iPhone that sends text to Claude and counts the tokens in it. Both operations, Messages and token counting, lie within the reach of the Claude API method designed for code running in iOS and macOS apps. The method is App Attest. Its access applies to one workspace, and those two capabilities are what it reaches there.